Halfway through a settings page on GitHub, an IT consultant is stuck on four entries about screenshots and previews, with no idea where the values should come from. He is deploying Anthropic's archived Long-Horizon Coding Agent demo to a client's AWS account.

According to the deployment checklist in LEARNINGS.md, these four repository variables are filled in from the CDK stack outputs:

- `SCREENSHOTS_BUCKET_NAME`
- `PREVIEWS_BUCKET_NAME`
- `PREVIEWS_CDN_DOMAIN`
- `PREVIEWS_DISTRIBUTION_ID`

The CDK stack is the infrastructure deployed earlier with `make deploy-infra`, which creates ECR, S3 buckets, CloudFront and IAM roles. In the checklist, infrastructure deployment comes before GitHub repository setup, so the consultant copies each value from the outputs of the stack he already deployed into the matching variable.